**Claude Code is in the middle of a long response and I have a quick question about something from earlier. I assume I have to wait or hit Ctrl+C?**

You don't need to do either. The `/btw` command, which asks a side question outside the conversation history, works while Claude is still processing a response. The side question runs independently, and the main turn carries on uninterrupted.

```
/btw which approach did we rule out earlier?
```

The side question sees everything in the conversation so far, with one gap: the reply Claude is still writing. Ask about earlier messages, finished replies, and tool results already gathered, but don't expect `/btw` to know what the in-progress reply says.